**`skills` in a subagent versus `context: fork` in a skill**

Claude Code offers two inverse ways to combine a skill with a subagent. With the `skills` field in a subagent's frontmatter, the subagent owns the system prompt and loads the listed skill content. With `context: fork` set in a skill, the skill's content is injected into whichever agent you specify. Neither approach passes along your conversation history: the subagent starts without it.

```yaml
# In a subagent
skills:
  - api-conventions
```

```yaml
# In a skill
context: fork
```